**`serverUrl` wildcards and case rules**

A `serverUrl` entry identifies a remote MCP server by URL in Claude Code's `allowedMcpServers` or `deniedMcpServers` list. The pattern may contain `*` wildcards, and `*` can even stand in for the whole scheme. Hostnames are compared without regard to case, and a trailing FQDN dot is ignored. This entry therefore matches `https://mcp.example.com/api`:

```json
{ "serverUrl": "https://Mcp.Example.com/*" }
```

Paths are treated differently from hostnames: they stay case-sensitive.